**Adspirer Advertising Agent: an overview**

Adspirer Advertising Agent is a plugin listed in the Claude marketplace at claude.com/marketplace/plugins/adspirer-advertising-agent. It lets a person run advertising campaigns from Claude, and the connection goes through Adspirer's hosted MCP server. MCP stands for Model Context Protocol, and "hosted" means here that Adspirer runs the server.

The listing names eight advertising platforms that can be run this way:

1. Google Ads
2. Meta (Facebook and Instagram) Ads
3. TikTok Ads
4. LinkedIn Ads
5. Microsoft Advertising (Bing)
6. Amazon Ads
7. Walmart Connect
8. ChatGPT Ads

Meta counts as one entry and covers both Facebook and Instagram. Microsoft Advertising is listed with Bing in parentheses.

For the early stage of a campaign, the listing describes keyword research with two kinds of live data. One is CPC, or cost per click, the amount an advertiser pays when someone clicks an ad. The other is search volume, a measure of how often a keyword is searched.

The listing also says that the plugin can launch campaigns and optimize them. It names three campaign types: PPC, paid social and retail media. PPC means pay per click, paid social means paid advertising on social networks, and retail media means advertising sold by retailers. By the listing's account, then, the plugin's work extends from keyword research to starting campaigns and improving them afterward.